Priya runs IT for a logistics firm that deployed Claude for M365 (Claude's Office add-ins) on the Bedrock direct path, where the add-in signs in with Microsoft Entra ID and assumes an AWS role to call Amazon Bedrock. Many employees sign in through Anthropic's Microsoft Entra application, but only the pricing team should be able to run Claude on the company's AWS bill.

The fix is to move Bedrock to an Entra application that her organization owns and to require assignment on it. The role's trust policy accepts tokens for each application ID it names, and the role is limited only when every one of those IDs requires assignment. During the migration Priya lists her own ID beside Anthropic's. She must finish by removing Anthropic's application ID from the identity provider's client ID list and from the trust policy; until then, the role is not limited.